**Q: My MCP server has three widgets. I assumed each one needs its own freshly prepared copy of the ext-apps bundle. Is that how it's supposed to work?**

That isn't necessary. The widget-templates reference of the `build-mcp-app` skill, in the `mcp-server-dev` plugin at anthropics/claude-plugins-official, advises bundling once per server startup, or at build time, and reusing the same `bundle` string across all widget templates. Here `bundle` is the `@modelcontextprotocol/ext-apps/app-with-deps` code rewritten to expose `globalThis.ExtApps`. Each widget's HTML carries the same `/*__EXT_APPS_BUNDLE__*/` placeholder, so you prepare the string a single time and repeat only the substitution for each file:

```typescript
const pickerHtml = readFileSync("./widgets/picker.html", "utf8")
  .replace("/*__EXT_APPS_BUNDLE__*/", () => bundle);
```